`AudioRawData` is the Zoom Meeting SDK class on Linux that carries raw audio. The Linux reference in the partner-built Zoom plugin (`anthropics/knowledge-work-plugins`) lists four methods:

```
GetBuffer()      -> char*     // audio buffer
GetBufferLen()   -> uint32_t  // length in bytes
GetSampleRate()  -> uint32_t  // sample rate in Hz
GetChannelNum()  -> uint32_t  // number of channels
```

The audio itself is uncompressed PCM, 16-bit and little-endian. Its sample rate is typically 32000 Hz, and it has 1 channel (mono) or 2 channels (stereo).